Every HTTP method and, by default, every path on the listed hosts are open to Claude once a credential is added to a Claude Tag Bundle. Sending path prefixes narrows the paths it covers. When creating the credential with the beta Claude Tag API, which only Claude Enterprise organizations can use, you name the hosts in `allowed_hosts`, label the credential with `display_name`, and place the secret in an object called `auth` (`Auth` in C# and Go).